An engineer at a research firm feeds Claude a mix of raw text notes and PDF reports, and he wants the references under each passage ordered by where they start. His first attempt sorted on one position field, which only some references have.

In the Claude API citations feature, the citation format depends on the document type: plain text gives a char location, PDF gives a page location, and custom content gives a content block location. The Claude Cookbook's Citations notebook (Python SDK, `claude-sonnet-5-5`) therefore sorts a text block's citations by whichever start field is present, checking with `hasattr` and falling back to 0:

```python
def get_sort_key(citation):
    if hasattr(citation, "start_char_index"):
        return citation.start_char_index
    elif hasattr(citation, "start_page_number"):
        return citation.start_page_number
    elif hasattr(citation, "start_block_index"):
        return citation.start_block_index
    return 0  # fallback

sorted_citations = sorted(content.citations, key=get_sort_key)
```

Here `content` is one text block from `response.content` that has citations.